Two questions sort out how a Claude API organization gets HIPAA coverage. Does it require a negotiated Business Associate Agreement (BAA)? Then it works with its Anthropic account team. Does it have a zero data retention (ZDR) arrangement? Then self-serve setup is unavailable, and Anthropic's HIPAA Implementation Guide describes how the BAA applies. An eligible organization that answers no to both can accept the standard BAA and permanently enable HIPAA readiness in the Claude Console.